Brief-section-drafter, a skill in the litigation-legal plugin of Anthropic's claude-for-legal repository, outputs a brief section in house style with verification markers inline, prefaced by notes for the reviewing attorney that are not part of the brief. The notes open with a work-product header that differs by user role, followed by these fields:

```markdown
## Drafting Notes — [Section] — [date]

**Theory tie-in:** [How this section supports the case theory]
**Authorities relied on:** [list — all need Shepardizing]
**Record cites to verify:** [N] flagged inline
**Open questions for the partner:** [anything the draft assumes that should be confirmed]
**Length:** [words/pages vs. house norm]
```